**Q: We're on Claude Platform on AWS. Do I fetch a telemetry destination with a bearer token at api.anthropic.com?**

**A:** The AWS version of the request uses a regional AWS host and signs the call with SigV4 (AWS request signing) using your AWS credentials:

```bash
curl https://aws-external-anthropic.$AWS_REGION.api.aws/v1/organizations/telemetry_destinations/$DESTINATION_ID \
    -H 'anthropic-version: 2026-10-21' \
    --aws-sigv4 "aws:amz:$AWS_REGION:aws-external-anthropic" \
    --user "$AWS_ACCESS_KEY_ID:$AWS_SECRET_ACCESS_KEY" \
    -H "x-amz-security-token: $AWS_SESSION_TOKEN" \
    -H "anthropic-workspace-id: $ANTHROPIC_AWS_WORKSPACE_ID"
```

The access key pair is passed with `--user`, the session token goes in `x-amz-security-token`, and the workspace ID goes in `anthropic-workspace-id`. `DESTINATION_ID` is the `tdst_...` ID of the OpenTelemetry destination, and the call reads its configuration, state, and most recent delivery results.